**Q: I'm new to Claude Code and keep seeing "skills" and "subagents" mentioned together. Are they two names for the same thing?**

No, they solve different problems. A skill is content: reusable instructions, knowledge, or workflows that can be loaded into any context. A subagent is a worker. It has its own isolated context, runs separately from your main conversation, and sends back only a summary of what it did.

Choose by what you need. Reference material and workflows that you invoke fit a skill, because the main benefit of a skill is sharing the same content across contexts. Tasks that read many files, work that runs in parallel, and specialized workers fit a subagent, whose main benefit is context isolation.